**Q: My Claude Code routine's fire URL has an ID beginning with `trig_`, but the parameter is called `routine_id`. Did I copy the wrong thing?**

You copied the right value. In the experimental endpoint `POST https://api.anthropic.com/v1/claude_code/routines/{routine_id}/fire`, the `routine_id` path parameter is a string that identifies the routine, your saved prompt, repository and connector configuration in Claude Code on the web. Despite the parameter's name, its value is prefixed `trig_`, not `routine_`.

The identifier is part of the URL displayed in the modal window when you add an API trigger to the routine in the Claude Code web UI, so you can use that URL as shown.